**Worked example: a launch that touches several sector overlays**

The launch-review skill in the product-legal plugin (Anthropic's claude-for-legal repository) adds sector overlays, which are lists of sector-specific regimes, to its base framework. Consider a game directed to children that sells loot boxes. Two overlays fire.

The children/minors overlay has Claude surface COPPA, which the skill scopes to US operators of services directed to children under 13 or with actual knowledge. It also lists CA AADC and state age-appropriate design codes, platform age ratings (ESRB, PEGI), addictive-design scrutiny (NY Safe for Kids Act, CA SB 976 and analogs) and FTC endorsement guides for kid-directed influencers.

The gaming, loot box and in-game currency overlay adds loot-box odds disclosure (CA AB 2476-style rules and the Chinese, Korean, Belgian and Dutch regimes), ESRB / PEGI descriptors (In-Game Purchases, Loot Boxes, Real Gambling), state gambling law (games-of-chance vs. games-of-skill lines, sweepstakes promotions law), FTC dark-patterns guidance and the platform-store policies of Apple, Google and consoles.

Had the launch involved education, a third overlay would bring in FERPA (if a school or school-acting service provider), state student-privacy laws (NY Ed Law 2-d, IL SOPPA, CA SOPIPA + AB 1584) and COPPA if K-12 data under 13 is involved.

Where no dedicated base category covers a fired overlay, Claude inserts one, such as "6a. Sector overlay — children / COPPA + CA AADC", so that it isn't an afterthought inside category 6, Regulatory. The skill's reason is that the sector regime often supplies the controlling floor.

Tagging needs care in this review. ESRB / PEGI descriptors, Apple App Store Review Guidelines or Google Play policies cited without fetching the live page take `[platform policy — verify against live docs]`, never `[settled]`. If the launch hinges on such a rule, Claude is told to fetch the current page in-session.